A few hundred property managers pay for their own Claude usage through a maintenance-ticket triage tool. Its developer is torn between polling every account each minute and never checking whether they are still connected.

Under Linked billing, part of the Claude Platform OAuth beta, customers can unlink at any time without Anthropic telling you, so you choose when your product finds out. There are three points:

- **When a request is refused:** find the cause of the refusal, and check whether the customer is still linked.
- **Before you bill:** check when the customer starts something in your product that bills them.
- **On a schedule:** check every customer, and keep your view of who's linked up to date.

Checking more often shows an unlink sooner, at the cost of more requests. The triage tool might check whenever a manager starts a bulk import of tickets.